Claude Models on Google Cloud (Anthropic managed), Claude Models on Google Cloud (Google managed) and Microsoft Foundry (hosted on Anthropic) share one availability entry for on-demand compaction. On all three, the feature is in beta and is reached through the Messages API, and the list of supported models is identical. On-demand compaction lets an application send a request with the `compaction` parameter and receive a summary of the conversation instead of a reply. Microsoft Foundry (hosted on Azure) is a separate case with its own, shorter model list.